**Can my Claude API key go straight into the `provider "anthropic"` block?**

Keep it out. A saved Terraform plan would hold any API key or token placed in that block. With the beta Anthropic Terraform provider (`anthropics/anthropic`) on the Claude API, the block needs `organization_id`, and the credential comes from elsewhere:

```hcl
variable "organization_id" {
  type = string
}

provider "anthropic" {
  organization_id = var.organization_id
}
```

At a terminal, sign in with `ant auth login`. In a pipeline, select a Workload Identity Federation profile with `ANTHROPIC_PROFILE`. When neither works and you need a key, the provider picks up an exported `ANTHROPIC_API_KEY`, so the secret never has to appear in the provider block.